"Wait until the agent goes quiet, then answer everything" was the rule in a seed catalogue's client code. It worked until the team started a large job over hundreds of product sheets and added tools that run in the background.

Claude Managed Agents (beta) has two kinds of tool call that are answered at the moment their own event arrives. The first is a call made with async tools: the client answers it at its own event, not from an idle. The second is a call from a thread of a dynamic workflow run, the feature meant for work with many pieces. Those threads cross-post their calls to the primary thread, and the client answers each one without waiting for a `requires_action` idle. The catalogue's handler should react per event, sending `user.tool_confirmation` with `tool_use_id` or `user.custom_tool_result` with `custom_tool_use_id`.